**Reasoning produced during a summary**

A math tutoring app returns Claude's thinking blocks, the reasoning portions of its replies, with every request. Students keep asking questions while the app condenses earlier parts of the lesson, and the developer wants to know what happens to the reasoning in those newer exchanges.

The condensing is background compaction, a beta on the Claude Messages API enabled with `compact-2026-09-04`. Exchanges that land while the summary is being written count as kept turns: they remain in the history after the summary block. On a model with preserved thinking, when the app sends thinking blocks back, the thinking inside those turns holds its validity only as long as the conditions for kept thinking are met.

The swap procedure matters here. The app appends new turns without editing existing history, and it sends the swapped history on the very first request after the block arrives.